A consultant reuses an old list of companies to build a funding roundup. Every name looks up without error, so he assumes every one is still in business. The S&P Global funding-digest skill, in the anthropics/financial-services repository, warns that a successful lookup does not prove this. Defunct companies still resolve in S&P Global's data, meaning the name matches a record, but they will never have new activity. The skill's example is Convoy, which shut down in October 2023. The skill's reference file `references/sector-seeds.md` flags these companies, and Claude is told to check that file before including a company in the digest.